`Stop` and `PostCompact` are two hook events in Claude Code, where a hook is logic that runs deterministically at a point in the agent lifecycle. A `Stop` hook can run deterministic checks on long tasks, or it can nudge Claude to keep going. A `PostCompact` hook can re-inject critical instructions after context compression has taken place.